**Which date goes in which header for tunnel calls?**

*I keep mixing up the two date-looking values when calling the Tunnels API by hand.*

The bare date is the API version, and the one prefixed with `mcp-tunnels-` is the beta flag. Every request to the Tunnels REST API (`/v1/tunnels`) on Claude Platform carries all three of these headers:

```http
Authorization: Bearer <token>
anthropic-version: 2026-10-21
anthropic-beta: mcp-tunnels-2026-06-22
```

Here `<token>` is the access token you get from the Workload Identity Federation (WIF) exchange, with the `workspace:manage_tunnels` scope. An Admin API key can't stand in for it. MCP tunnels are in research preview, and this header set is for Claude Platform only, because a tunnel in Claude Enterprise uses its own tunnel credentials.